In use is the state of a customer-managed encryption key (CMEK) in which Claude reads and writes the customer's data. A CMEK key, which lives in the customer's key management service, begins in the Not attached state and reaches In use through the attach action. That move goes one way. An attached key can't be removed or replaced, so no transition leads back to Not attached.